**`/v1/files` response formats with and without the beta header**

`/v1/files`, the Files API, left beta on the Claude API on August 19, 2026. From then on the `files-api-2025-04-14` header was no longer required, yet it still selected the response format.

- Header sent: the request kept working and returned the previous format.
- Header omitted: the request used the current format, with `expires_in_seconds` at upload, `expires_at` on file objects, and `page` and `next_page` pagination plus an `ids[]` filter when listing files.